**Does every MCP server have to be publicly exposed before an agent in Claude Managed Agents can call it? I'd rather keep our ticketing server private.**

It can stay private. Claude Managed Agents, which is in beta (header `managed-agents-2026-04-01`), supports two kinds of MCP (Model Context Protocol) servers. The first is a remote MCP server that exposes an HTTP endpoint. The second is a private MCP server, which Managed Agents reaches through MCP tunnels, and that is the route for your ticketing server.

The MCP connector is how you declare MCP servers on an agent. Check the server's transport as well: it should support MCP's streamable HTTP transport, although a server limited to the deprecated SSE transport still works through an automatic fallback.